Five executors in the beta advisor tool on the Claude API can take guidance from a Haiku model. They are Claude Haiku 4.5, Claude Sonnet 4.6, Claude Opus 4.6, Claude Sonnet 5 and Claude Haiku 5.5, where "executor" means the model doing the task. The Haiku advisor in question is `claude-haiku-5-5`. One other advisor is supported by precisely those five and no others: `claude-sonnet-5`. Replacing Claude Haiku 5.5 with Claude Sonnet 5 in the tool definition's `model` field, or the reverse, never changes whether a pair is valid.